**Two questions an event loop asks, and which one async tools change**

An event loop for a Claude Managed Agents session has to know when to answer a tool call and when to quit. In a session created with async tools, where the agent continues while calls are open, the first answer is new: respond as soon as the event for the call arrives, with no idle needed. The second answer is the familiar one. An idle at `requires_action` means there is more to read, and every other idle ends the loop. That quitting rule is called the idle-break gate.